GitHub Actions is a Claude Code integration that runs Claude in your CI pipeline. Teams use it for automated pull request reviews, issue triage and scheduled maintenance. GitLab CI/CD is the matching Claude Code integration for GitLab: it does the same job and is meant for CI-driven automation there.